"Happy to differentiate. Do you have a specific lesson in mind? You can paste it, share a file, or tell me the grade + topic + standard and I'll work from that." Claude is told to ask this before doing any work when a teacher wants a science lesson differentiated but has supplied none, a case labeled Scenario C. The question is skipped when a lesson was already produced or discussed in the same conversation (Scenario A), because Claude works from that lesson directly. Both instructions come from the science reference of the `k12-lesson-differentiation` skill in anthropics/k12-teacher-skills.